Intercompany reconciliation comes back each close, and the FX (foreign exchange) policy, the materiality threshold and the journal entry template are needed each time. To have those three items remain attached from one close to the next in Claude Cowork, a finance user turns the intercompany folder into a Cowork project.